A freelance mobile developer has agreed to add video meetings to a client's iPhone app. Before writing any code, she wants a complete checklist of the configuration values she will have to collect.

The partner-built Zoom plugin in Anthropic's GitHub repository anthropics/knowledge-work-plugins is a Claude plugin for planning, building and debugging Zoom integrations. Its reference for the Zoom iOS Meeting SDK lists six environment variables:

- `ZOOM_SDK_KEY`, the SDK signing identity
- `ZOOM_SDK_SECRET`, the server-side signing secret
- `ZOOM_MEETING_NUMBER`, the meeting identifier
- `ZOOM_MEETING_PASSWORD`, the meeting passcode
- `ZOOM_ROLE`, the signature role
- `ZOOM_ZAK`, the host authorization token

Not all six apply every time. The key, the secret and the role are required. The meeting number is used to join or start a meeting, the passcode is conditional, and `ZOOM_ZAK` is needed for a host start.